Windsor.ai for Shopping Feeds, a plugin in the Claude marketplace, includes six skills, each named for the platform it works with through Windsor.ai. The skills are `facebook-ads`, `google-ads`, `google-analytics-4`, `google-merchant-center`, `google-search-console` and `microsoft-ads`. Four of the six cover Google products, one covers Meta Ads, and one covers Microsoft Advertising (Bing Ads).